**Exercise with solution: identify the Claude platform from its preserved thinking support**

Eight platforms list preserved thinking, the feature that determines which thinking blocks from earlier turns a Claude model can use: the Claude API, Amazon Bedrock, Amazon Bedrock (bedrock-runtime), Claude Platform on AWS, Claude Models on Google Cloud (Anthropic managed), Claude Models on Google Cloud (Google managed), Microsoft Foundry (hosted on Anthropic), and Microsoft Foundry (hosted on Azure). Find the one that fits all four clues.

1. It lists the feature for Claude Opus 5.6.
2. It lists the feature for Claude Mythos 5.1.
3. It is one of the Google Cloud offerings.
4. It does not list the feature for Managed Agents.

**Solution**

*Clue 1.* Claude Opus 5.6 follows the same pattern as Claude Fable 5.2: both are listed everywhere except Amazon Bedrock (the offering distinct from bedrock-runtime) and Microsoft Foundry (hosted on Azure). Six platforms remain.

*Clue 2.* Claude Mythos 5.1 and Claude Mythos 5.2 are unlisted on those same two platforms and also on Claude Platform on AWS. Five are left: the Claude API, Amazon Bedrock (bedrock-runtime), Microsoft Foundry (hosted on Anthropic), and the two Google Cloud offerings.

*Clue 3.* Two candidates survive, and model names cannot separate them. Each supports the nine models that the Claude API does: Claude Fable 5.2 and 5.1, Claude Mythos 5.2 and 5.1, Claude Opus 5.6 and 5.5, Claude Sonnet 5.6 and 5.5, and Claude Haiku 5.5.

*Clue 4.* The Anthropic managed offering lists preserved thinking for both the Messages API and Managed Agents, which rules it out. The answer is Claude Models on Google Cloud (Google managed), where the listing covers the Messages API only.